Feedback on a vintage-furniture appraisal agent arrives in two piles. Some dealers say each comparison is too shallow. Others say a single appraisal drags on through too many lookups. The developer, who runs Claude Opus 5.6 from Python, wonders which setting to touch.

Each pile has its own control on the Messages API. The effort parameter governs how deeply Claude reasons about each step, so it answers the first complaint. A task budget governs how much total work Claude does across the agentic loop, so it answers the second. Effort tunes depth, the task budget tunes breadth, and the two are complementary:

```python
output_config = {
    "effort": "high",
    "task_budget": {"type": "tokens", "total": 64000},
}
```

Task budgets are in beta, need the `task-budgets-2026-03-13` header, and are advisory, so Claude Opus 5.6 might occasionally exceed the total.